`onRequestForLiveTranscriptReceived(unsigned int requester_id, bool bAnonymous)` is the listener method the host receives when someone asks for a live transcript. In the Zoom plugin's Windows Meeting SDK captions example (`anthropics/knowledge-work-plugins`), it logs who made the request. The numeric `requester_id` is printed when `bAnonymous` is false, and the text "(anonymous)" replaces it when `bAnonymous` is true.

```cpp
std::cout << "Live transcript requested by user "
          << (bAnonymous ? "(anonymous)" : std::to_string(requester_id))
          << std::endl;
```